**The `/effective` and `/audit` admin endpoints**

Two read endpoints sit under the spend limits path of the Claude apps gateway admin API. `GET /v1/organizations/spend_limits/effective` returns, per principal (a developer identified by OIDC `sub`) and per period, the resolved cap and to-date spend. `GET /v1/organizations/spend_limits/audit` returns the trail of admin mutations, newest first, and takes the query parameters `limit` and `after_id`.

```bash
curl -sS "https://claude-gateway.internal.example.com/v1/organizations/spend_limits/audit?limit=20" \
  -H "x-api-key: $GATEWAY_ADMIN_WRITE_KEY"
```